**Q: The SDK's auto-resume middleware handles everything, so I can keep a short total request timeout on my client, right?**

That assumption doesn't hold. With Resumable Messages (a Claude API beta, header `resumption-2026-10-08`), the server timeout is one of the points where the API can pause a turn and return a resumption token, the value that lets a later request continue the turn. If your client caps the duration of a whole request, make that cap equal to the server timeout or longer, so the client is still waiting when the response arrives. The rule covers both approaches: a manual resume loop, and automatic resuming through the SDK, such as `BetaAutoResumeMiddleware` in Python. If a request in your setup can't run for 60 minutes, shorten the server timeout so the turn pauses sooner.